Anthropic's Founder's Playbook includes a post-interview exercise that repeats after every five customer interviews. The founder directs Claude Cowork, the Claude workspace for research and analysis across files, to synthesize the notes and produce two lists: the evidence that supports the hypothesis and the evidence that challenges it. If the supporting list is significantly longer than the challenging one, the founder asks Claude whether that asymmetry reflects what is actually in the data or what the founder was hoping to find.